# How to stream a reply from Claude Opus 5.6

Streaming delivers a Claude Messages API response piece by piece as it is produced. The transport is server-sent events (SSE), and every event pairs a named type with JSON data. There are three ways to switch it on.

**In the request body.** Add `"stream": true` when you create the Message.

**From the `ant` command-line tool.** Pass the `--stream` flag to `ant messages create`:

```bash
ant messages create --stream \
  --model claude-opus-5-6 \
  --max-tokens 1024 \
  --message '{role: user, content: "Hello"}'
```

**From the Anthropic Python SDK.** Open `client.messages.stream()` in a `with` statement and loop over the stream's `text_stream` iterator:

```python
import anthropic

client = anthropic.Anthropic()

with client.messages.stream(
    max_tokens=1024,
    messages=[{"role": "user", "content": "Hello"}],
    model="claude-opus-5-6",
) as stream:
    for text in stream.text_stream:
        print(text, end="", flush=True)
```

Each pass through the loop prints the next fragment of text. The `end=""` argument keeps fragments on one line, and `flush=True` shows them at once.

**What the text looks like on the wire.** If you parse the events yourself, look for `content_block_delta`. Such an event holds an `index`, which identifies the content block being extended, and a `delta` object. For text, the delta's type is `text_delta` and the characters sit in its `text` field:

```json
{
  "type": "content_block_delta",
  "index": 0,
  "delta": { "type": "text_delta", "text": "Hello frien" }
}
```

As this sample shows, a fragment can stop in the middle of a word, so append the fragments for a given `index` in the order they arrive.